**Q: How many tools can be marked `strict: true` in one request to Claude Sonnet 5.6? I have about 60.**

Sixty fits. Claude Sonnet 5.6 allows 256 strict tools in a single request, whereas Claude 5.5 and earlier models allow 20. The limits that those earlier models put on optional parameters and union-type parameters don't apply to Claude Sonnet 5.6 either.

Only the complexity limits loosened. The other JSON Schema limitations for structured outputs and strict tool use remain: strict tool use supports a subset of JSON Schema, and most nonstandard keywords return a 400 error. Set `strict: true` only on tools that need it, and note that the MCP, computer use and browser use toolsets don't accept it.